**Is the Claude Code MCP allowlist airtight?**

Experienced admin here. We have `allowedMcpServers` locked to managed settings. Can I tell the team that nothing outside the list will ever connect?

Not quite, because there are three known gaps. First, some servers skip the allowlist check, among them every `managedMcpServers` entry your organization provides, in-process `type: "sdk"` servers, and some built-ins such as the `ide` server that Claude Code connects to in a running VS Code or JetBrains IDE. Second, in the desktop app's local and SSH sessions, the allowlist doesn't filter claude.ai connectors. Third, in cloud sessions a connector can have a different URL, one that the `serverUrl` entry you wrote for it doesn't match. Connectors in cloud and desktop app sessions have their own controls, so review those separately from the Claude Code allowlist.